**Send Events URL on Google Cloud (Anthropic managed)**

On Google Cloud (Anthropic managed), the beta Send Events endpoint of Claude Managed Agents is reached on the host `claude.googleapis.com`. Its path names the Google Cloud project, a location and the workspace ID, followed by `invoke` and the usual `/v1/sessions/{session_id}/events`. The location in Anthropic's example is `global`.

```
https://claude.googleapis.com/v1/projects/$ANTHROPIC_GOOGLE_CLOUD_PROJECT/locations/global/workspaces/$ANTHROPIC_GOOGLE_CLOUD_WORKSPACE_ID/invoke/v1/sessions/$SESSION_ID/events
```